While writing an architecture overview for a survey-analysis tool, a developer reaches the part that lists what each service keeps. Her tool sends survey answers to Claude together with a description of the fields it wants back, and she needs an accurate line about what is retained.

Her tool uses structured outputs on Claude Platform, the feature that makes Claude's response follow a JSON schema. Its eligibility for zero data retention (ZDR) is qualified. Prompts are not stored, and neither are Claude's outputs. The one item that is cached is the JSON schema, for up to 24 hours since it was last used. Restrictions apply to Covered Models.

For her overview, this means the survey answers in the prompt and the returned labels are not stored under these terms, while the schema is cached. The 24-hour window counts from the schema's most recent use.